**Reference table: when Claude Code reruns `apiKeyHelper`**

`apiKeyHelper` is the Claude Code setting that names a shell command whose output becomes the credential for model requests. The output is cached, and four events cause a fresh run.

| Event | Applies to | Version |
| :- | :- | :- |
| The cache lifetime ends | Five minutes by default, or the interval in `CLAUDE_CODE_API_KEY_HELPER_TTL_MS` | No minimum stated |
| A request fails with `401` or `403` | The Anthropic API, directly or through an LLM gateway | No minimum stated |
| A request fails with `401`, but not `403` | An LLM gateway, with one of the skip variables below set | v2.1.318 or later |
| The cached output is a JWT that expired after the helper produced it | Checked before sending to the Anthropic API, directly or through an LLM gateway | v2.1.246 or later |

The skip variables for the third row are:

- `CLAUDE_CODE_SKIP_VERTEX_AUTH` for Google Cloud's Agent Platform
- `CLAUDE_CODE_SKIP_ANTHROPIC_AWS_AUTH` for Claude Platform on AWS
- `CLAUDE_CODE_SKIP_MANTLE_AUTH` for Amazon Bedrock Mantle

Rows two to four share two conditions: the helper's output must be the credential that Claude Code sends, and `ANTHROPIC_AUTH_TOKEN` must not be set.

Reading the table for a case: a session reaches Amazon Bedrock Mantle through a gateway with `CLAUDE_CODE_SKIP_MANTLE_AUTH` set, and the gateway returns `403`. Row three doesn't fire, since it covers `401` only. A `403` on a gateway request to the Anthropic API would fire row two.